**Q: Exact thresholds for the coaching flags in the Common Room manager-report skill?**

The manager-report skill in the partner-built Common Room plugin uses coaching flags only for 1:1 prep on one rep, never against other reps or the team. Its thresholds include:

- **Dormant:** no action for 90+ days, read from `lastActionedAt`. The rep may have left the team, so Claude suggests checking.
- **Active but not acting:** page views in the window, with 0 on every metric.
- **Big drop:** under half the rep's own average of the previous 4 weeks, not just under last week.
- **Researching but not sending:** sequence sends under a quarter of the rep's own `contactsResearched`.
- **Disqualifying a lot:** `tasksDisqualified` more than half of `tasksMarkedDone`.

These are prompts for a conversation, not verdicts.